OpenDyslexic and Atkinson Hyperlegible Next are both available as typefaces for the Claude app's interface. They are two of five choices, and the other three are Anthropic Sans, System, and Default. The list belongs to the setting called Interface font, which is on Settings > Appearance and, in the older Settings layout, on Settings > General.